**Why an agent harness resends everything on each turn**

On every turn, an agent built on Claude has to send its instructions, its tool descriptions and the record of all past actions again, along with whatever context is new. The harness, which is the scaffolding code that runs the agent's loop, assembles this package. Repetition is required because earlier turns of the conversation are not visible to Claude unless the harness includes them. This follows from the design of Anthropic's Messages API, which is stateless.